A coffee importer on Claude Enterprise has separate organizations for sourcing, roasting and retail. The developer of its reporting job figures she can start with a credential for sourcing and widen it to the other two next month.

That plan runs into how Compliance Access Keys, the Compliance API credentials for Claude Enterprise, are scoped. A key's access is set when it is created, so the organizations it covers have to be chosen beforehand.

Where the key is made matters as well. A primary owner or organization owner can create one in claude.ai, and that new key covers one organization and can access only that organization. The exception is a key created at admin.claude.com. A key for the parent organization can access every organization beneath the parent. If the job must span all three, she settles that before anyone clicks **Create key**.